**When a few minutes of overlap does not feel like enough**

A team polling the Compliance API for Claude Enterprise sessions on users' machines may want stronger coverage than starting each `updated_at.gte` window a few minutes early. Stretching that overlap is one option, but a more thorough one exists. From time to time, go back over an older window and retrieve those sessions or their messages again. Direct retrieval always shows the exact latest retained call, whereas the list's `updated_at` is only a lower bound. This periodic revisit is called a reconciliation pass.